**Reconstructing what Claude did after one Cowork prompt**

One user prompt in Claude Cowork can trigger multiple events, and an investigator may need to see them together as Claude's full response to that input. Cowork's OpenTelemetry stream, available to Team and Enterprise organizations, makes this possible by tying together all events that stem from the same prompt. The attribute that carries the link is `prompt.id`.